**Is there an Anthropic course for researchers who want to get better at using AI, and how long does it take?**

Yes. Claude Academy offers AI Fluency for Scientists, which is currently labeled beta. It is a structured program that teaches you to approach your scientific work in an AI-fluent way, and it is aimed at working scientists in the life sciences. The course contains 40 lessons and takes about 3 hours in total. If you are looking for a credential, note that it does not award a completion badge when you finish, so plan to take it for the skills themselves.